Nothing gets through: a developer of a stargazing trip planner sends Mythos 5.1 request after request, each simpler than the last, and all of them return 400.

The payload is fine. The cause is the organization's data-retention setting. Fable 5/5.1/5.2 and Mythos 5/5.1/5.2 return a 400 on every Claude API request from an organization set to zero data retention (ZDR) or to retention below 30 days. Claude Opus 5.6 does the same unless the organization is authorized.

There are two ways forward. The planner can use a model without the requirement:

```json
"model": "claude-opus-5-5"
```

Otherwise retention has to be turned on, and that is a choice for the user to make. Until one of these happens, editing the request body will not clear the error.